**Decision guide: terminal view, browser viewer, or event commands for a Managed Agents session**

The ant CLI offers three ways to watch and steer an existing Claude Managed Agents session. The right one depends on who is driving and what needs to be visible.

*A person at an interactive terminal.* Run `ant beta:sessions connect` with the session ID and no `--web` flag. This form requires an interactive terminal. In a multiagent session, where one agent delegates work to others, it follows the primary thread. That thread includes the messages passed between the agent the session runs and the agents it delegates to.

*A person who needs every thread of a multiagent session.* Add `--web`:

```bash
ant beta:sessions connect sesn_011CZkZAtmR3yMPDzynEDxu7 --web
```

The CLI starts a local server on `127.0.0.1`, serves the Claude Console's session viewer from it, prints the URL and opens your browser. The browser viewer follows all threads of a multiagent session, and it supports sending messages, interrupting the agent, and allowing or denying tool calls. Pass `--no-browser` if you don't want the browser launched. The server stays up until you press Ctrl+C.

*A person on a machine with no browser.* Stay with the terminal view. The local server behind `--web` refuses connections from other machines, so a browser on a different computer cannot reach it. The page talks only to the local `ant` process, which makes the API requests, and your credentials stay inside the CLI.

*A script with no person attached.* Use `ant beta:sessions:events stream` and `ant beta:sessions:events send`, which are the commands meant for scripts, in place of the interactive view.